Say the second Helm install of an MCP tunnel in Claude Enterprise was set up with a count of `1` so that it fit beside a default install's two tunnel clients during a certificate option change. With the first install removed, you can bring the second up to the first install's value if you want to. To do so, raise `gateway.replicaCount` on the second install and apply the change.